**Single-select and multi-select enums in SEP-1330**

Single-select and multi-select enums are two categories that SEP-1330, a Model Context Protocol (MCP) proposal created on 2025-08-11, introduced for enum schemas. A single-select schema is for cases where only one value can be chosen. A multi-select schema is for cases where more than one value can be chosen. The proposal noted that asking a user for several entries is a common pattern, and it compared the two categories to radio buttons and checkboxes in a user interface. SEP-1330 is a historical record; the current MCP specification governs.